**Is it true that Augment Code moved its live product over to Claude in a single weekend?**

Yes, according to co-founder Scott Dietzen, who is quoted in Anthropic's case study on Augment Code. He said, “We switched our production site to Claude in a weekend based on the quality.” Dietzen tied that judgment to Claude Sonnet, saying, “Sonnet has abilities beyond other code models.” His quotation names Sonnet without a version number, and the comparison with other code models is his own assessment. The case study uses both remarks to illustrate code understanding, one of three main reasons Augment chose Claude on Google Cloud after testing multiple AI models.